Minutes of setup and no engineering work are what one Claude Marketplace listing says it takes to give Claude a direct connection to live HR data. That claim comes from the listing for Shapes, and it refers to connecting Shapes MCP to Claude. An "Add to Claude" link, which opens in a new tab, appears on the same page.